What a model types and what a browser opens can differ: a missing scheme means `https://`, and a backslash reads as a slash. A check on `navigate` addresses has to evaluate the browser's reading. The Anthropic Python SDK's sample `url_policy` for `browser_toolset_20260801` (an example, not production code) applies both conversions, parses with `urlsplit` and compares a lowercased hostname. It needs no handler for malformed input, because an exception raised by the parser refuses the navigation.

```py
# excerpt from the body of a url_policy; needs `import re` and urlsplit from urllib.parse
with_scheme = url if re.match(r"[a-z][a-z0-9+.-]*:", url, re.I) else f"https://{url}"
parts = urlsplit(with_scheme.replace("\\", "/"))  # a parse error raises, which also refuses
host = (parts.hostname or "").lower()
```